**Why project sessions are missing from the remote session list**

*I list all remote sessions with no filters, so I should have everything from our projects in the new projects experience. Yet some are absent. Why?*

The unfiltered Compliance API list, `GET /v1/compliance/apps/sessions/remote`, isn't complete for those projects. Three gaps apply to Claude Enterprise organizations:

1. Sessions that began before November 13, 2026 can be omitted. This holds whether or not you filter by project.
2. With no `project_ids[]` filter, sessions are omitted if they began before the Compliance API covered these projects for your organization. Passing `project_ids[]` is the way to list them.
3. Also with no filter, the list omits runs of a project's Claude Code scheduled tasks that have a session of their own.

Run project-filtered requests alongside the general listing to recover the second group.